An admin who controls plugins and has not released one yet does not block a renewal risk audit in Claude Cowork. The prompt that asks Cowork to score renewing accounts red, yellow, or green runs with no plugin added, so the user can move on to connecting tools and choosing a working folder. The step being skipped in that case is adding the Sales plugin, which is helpful but not required.